**An example prompt for a clickable syllabus map in Claude**

A prompt that gets Claude to build an interactive syllabus map has three parts. It asks Claude to map out which topics actually depend on which. It asks to see where there is flexibility and where the sequence is locked. It then requests the click behavior with the sentence "If I click a topic, tell me if there's another common way to order it." The syllabus is attached to the same chat.